**Isn't `createSession()` with `send` and `stream` the way to do multi-turn work in the TypeScript Claude Agent SDK? That's what my older code uses.**

Not any longer. `createSession()` and its `send` / `stream` pattern belonged to the experimental V2 session API, which was removed in TypeScript Agent SDK 0.3.142. Rewrite the code around the `query()` function and its session options. Setting `continue: true` picks up the most recent session in the current directory without an ID. The `resume` option takes a session ID and returns to that particular conversation. Forking creates a new session from a copy of an existing session's history and leaves the original unchanged.

```typescript
query({ prompt: "Now refactor it to use JWT", options: { continue: true } })
```